A hotel group's telecom engineer, Sunita, is tidying up which numbers one property can show when its staff call guests. An old number has to go and a new one has to be added, for that property alone.

The Zoom Phone API keeps these as a site's customized outbound caller ID phone numbers, at one path with three methods:

```
GET    /phone/sites/{siteId}/outbound_caller_id/customized_numbers
POST   /phone/sites/{siteId}/outbound_caller_id/customized_numbers
DELETE /phone/sites/{siteId}/outbound_caller_id/customized_numbers
```

According to the Phone reference in the partner-built Zoom plugin for Claude, `GET` lists the numbers under the operation ID `listSiteCustomizeOutboundCallerNumbers`, `POST` adds numbers as `addSiteOutboundCallerNumbers`, and `DELETE` removes them as `deleteSiteOutboundCallerNumbers`. Because the path contains `{siteId}`, Sunita addresses a single phone site. The account has a separate path, `/phone/outbound_caller_id/customized_numbers`, which carries no site ID and is not the one for her job.